"Our brand styles from claude.ai/design aren't in my + menu," a sales engineer tells her team before a pitch. In Claude's Settings > Design systems she does see the entry, marked with a **Standalone** tag.

That tag means the design system (the saved set of brand colors, type and components) still lives in standalone Claude Design and hasn't been migrated. Claude can't use it in conversations until it is. The migration starts from the Artifacts page.

If she can't find where to start it, there are two things to check. Someone in the organization may have run it already, and Settings > Design systems shows what came over. Design systems may also be off for the organization, in which case an owner turns them on under Organization settings > Artifacts. Design systems are in beta on Pro, Max, Ultra, Team and Enterprise plans.